An escape-room booking site has a developer inspecting raw records from its log of Anthropic access events. Some records begin with the byte `0x01`, so the code treats them as tree branches, and no proof ever checks out.

Two unrelated bytes share that value. The Access Transparency transparency log on Claude Platform (beta, read through the Compliance API) is a Merkle tree that uses RFC 6962 hashing. A leaf entry starts with its own schema-version byte, `0x01` or `0x02`, followed by canonical JSON. The hashing prefix sits outside the entry: `0x00` for a leaf and `0x01` for an interior node, which combines two child hashes.

```python
import hashlib

def leaf_hash(entry: bytes) -> bytes:      # entry already holds its version byte
    return hashlib.sha256(b"\x00" + entry).digest()

def interior_hash(left: bytes, right: bytes) -> bytes:
    return hashlib.sha256(b"\x01" + left + right).digest()
```

The hash input for a version `0x01` leaf therefore begins `0x00`, `0x01`, then the JSON.